**Q: Does reasoning come out of my output limit on Claude Sonnet 5.6, or is it tracked separately? My Go service sets a tight cap.**

It comes out of the same limit. On Claude Sonnet 5.6, thinking counts toward `max_tokens`, which is `MaxTokens` in the Go and C# SDKs and `maxTokens` in Java and PHP. Thinking is also billed as output.

With a tight cap, the model can spend the whole allowance on thinking, and the response ends with `stop_reason: "max_tokens"` before any text is written. Your service should check the stop reason on each response instead of assuming that text exists. If the code previously ran without thinking, raise the limit. At `low` effort, add about 16,000 tokens for coding, agents and documents, or about 1,024 for classifiers, chat and support.